**Q: Is there a simple pattern for handling a long PDF a few pages at a time in Python, writing each batch to its own file?**

The memory management tip in the pdf skill's reference in Anthropic's anthropics/skills repository does this with pypdf. Its function `process_large_pdf(pdf_path, chunk_size=10)` steps through the document with `range(0, total_pages, chunk_size)`, so chunks hold 10 pages by default. The line `end_idx = min(start_idx + chunk_size, total_pages)` keeps the last chunk from running past the final page. Every chunk gets a new `PdfWriter`, receives its pages, and is saved as `chunk_{start_idx//chunk_size}.pdf`, which yields `chunk_0.pdf`, `chunk_1.pdf` and so on.

```python
from pypdf import PdfReader, PdfWriter

def process_large_pdf(pdf_path, chunk_size=10):
    reader = PdfReader(pdf_path)
    total_pages = len(reader.pages)

    for start_idx in range(0, total_pages, chunk_size):
        end_idx = min(start_idx + chunk_size, total_pages)
        writer = PdfWriter()

        for i in range(start_idx, end_idx):
            writer.add_page(reader.pages[i])

        with open(f"chunk_{start_idx//chunk_size}.pdf", "wb") as output:
            writer.write(output)
```